**How does the ralph-loop plugin get started? What do I pass to its setup script?**

According to the plugin-settings reference in Anthropic's plugin-dev toolkit for Claude Code, the ralph-loop plugin is initialized by `scripts/setup-ralph-loop.sh`. That script creates the state file `.claude/ralph-loop.local.md`, which holds the loop's configuration and prompt. It reads three positional arguments:

```bash
PROMPT="$1"
MAX_ITERATIONS="${2:-0}"
COMPLETION_PROMISE="${3:-}"
```

The first argument is the prompt to loop. The second is the maximum number of iterations, which defaults to 0 when omitted. The third is the completion promise, the text that signals the work is done, and it defaults to an empty string. Once the file is written, the script prints `Ralph loop initialized: .claude/ralph-loop.local.md`.